**Q: Cursor is hovering over the accept button for the EFS terms. Anything to look at on the card first?**

Yes, read its wording. In the Verification Portal (portal.anthropic.com), the **Enterprise Frontier Safeguards** card sits under **Programs**, and for a company offering EFS to customers on Claude Platform it should mention your customers. There are three possible situations:

- The card mentions customers: this check passes.
- The card doesn't, and the portal asks about use: select **Customer use** before accepting. Your company can't switch back from that choice on its own.
- The card doesn't, and **Customer use** is never offered: stop there and ask your Anthropic account team.